**Q: I've bought lead lists for years and bigger always felt like better value. I assume the lead-finder skill in Anthropic's Small Business plugin aims for several hundred companies?**

It aims much lower. The lead-finder skill treats the five-hundred-row list as a failure, because a huge list transfers the qualification work back to the owner, which is the work they wanted to hand off. The owner opens it, cannot tell where to start, and never opens it again. The skill's bad example scrapes every company in the category within 50 miles and delivers 512 rows. Claude is told to deliver forty to sixty rows instead, each with a reason to call, sorted by score, and to say what was cut and why:

```
47 companies met the bar; 61 more were found and cut for weak fit.
```